**Before and after: a Cox Communications seller prepares for a call**

The Claude case study on Cox Communications, dated June 29, 2026, shows how sales preparation changed once Cox and Accenture rebuilt it.

**Before**

Consider a field seller heading to a street of small businesses. The seller opened Salesforce, researched each prospect by hand and assembled a prep sheet, sometimes printing it to carry into meetings. The list that sent the seller there was unreliable. Cox's lead lists ran only about 13% accurate and were expensive to build, and sellers and marketers ended up pursuing prospects that led nowhere.

**After**

The same seller has SAMI, the sales side of Cox's "ami" suite of marketing and sales agents. SAMI runs on Claude through Amazon Bedrock, as the other "ami" agents do. It can help proactively identify high-priority opportunities for the seller and then help pursue them. A prep document, call script or customer email that used to be built by hand is assembled automatically, with these elements:

- account history
- product usage
- prior call-center sentiment
- propensity to buy
- a recommended script for the customer's micro-industry
- competitive intelligence pulled from public signals

**Reported results**

According to the case study, the prep that a seller does before a sales call went from hours to minutes. Validating and enriching sales leads became 86% cheaper, and the case study reports accuracy for that work rising from 18% to 97%.